**Two of my application's tools got called in a Claude Managed Agents session. I answered one and nothing moved. Shouldn't the first result wake it up?**

One answer isn't enough while another blocking call is still open. The session continues once every blocking custom tool call is resolved. Go through each `agent.custom_tool_use` event: send a `user.custom_tool_result` for an allowed call, and a `user.tool_confirmation` first for one whose `evaluated_permission` is `ask`. A denied call gets no result. On a paused session, `stop_reason.event_ids` on the latest `session.status_idle` event lists the calls to answer.

Async tools behave differently. With them, the session can stay `running` while calls are outstanding, so a `running` status doesn't prove that nothing is waiting on your application.